A biostatistician reviewing a forecast notices that several fields in one trial's record are empty, and she asks why nobody filled them with reasonable values.

The empty fields are deliberate. The record was built by the Clinical Trial Forecast skill (Anthropic's anthropics/life-sciences repository) in a run with web search but no registry connector and no web fetch. For such a record, the skill tells Claude to fill only the fields that a search result states. The registry's own page text comes first, when a result shows it, followed by the sponsor's releases and publications. Values are copied as given. Every other field is left `null` or `[]`. This matches the skill's wider rule never to fill a gap from memory as if it came from a source, so a blank means no search result stated that value.